**Q: I just put something new into a profile directory, and my srt sandbox on Windows can't read it even though its neighbours are readable. What's going on?**

The directory may be one that Anthropic Sandbox Runtime (srt) grants child by child, rather than whole. In such a directory a new item becomes readable only at the next refresh of the profile read grant. A refresh needs your running sessions closed, because srt changes the grant only while no sandbox session or command of yours is running. Close them, then run the grant again:

```
srt-win profile grant
```